`audioHelper->subscribe()` turns on raw audio capture in the Zoom Video SDK for Linux. The helper comes from the SDK object, called `video_sdk_obj` in the Zoom plugin's Linux guide in anthropics/knowledge-work-plugins. That guide places the subscription inside either `onSessionJoin` or `onUserAudioStatusChanged`. Afterward, audio is delivered to callbacks such as `onMixedAudioRawDataReceived(AudioRawData* data_)`.

```cpp
// Subscribe to audio in onSessionJoin or onUserAudioStatusChanged
IZoomVideoSDKAudioHelper* audioHelper = video_sdk_obj->getAudioHelper();
audioHelper->subscribe();
```